**`httpx2` and `base64`: preparing an image in Python**

`httpx2` and `base64` are the two imports in a Python pattern for sending a downloaded image to Claude through the Messages API. `httpx2.get(image_url).content` fetches the image, `base64.standard_b64encode` encodes it, and `.decode("utf-8")` produces the string for the `data` field. The finished image block goes in the `content` list of the user message.

```python
import base64
import httpx2

image_url = "https://platform.claude.com/docs/images/vision-example.jpg"
image_data = base64.standard_b64encode(httpx2.get(image_url).content).decode("utf-8")

content = [
    {
        "type": "image",
        "source": {"type": "base64", "media_type": "image/jpeg", "data": image_data},
    },
    {"type": "text", "text": "What is in the above image?"},
]
```